# Infrastructure request: public ingress for our Inference hooks server

**To:** network team

**Background.** Our organization is on Claude Enterprise, the only kind of organization that can use Inference hooks. With this feature, Anthropic calls an HTTPS service that we operate, called an AI security server, once a request is governed. Each call is a signed `POST` with the conversation transcript, and our server answers allow or deny.

**Addressing**

- Please assign a publicly routable IPv4 address. Dual-stack is fine, but Anthropic connects over IPv4 even when IPv6 addresses exist.
- The address can't fall in a private, loopback or carrier-grade NAT range. Anthropic refuses those when it connects.
- The URL's host can't be `localhost` or an IPv6 address.

**TLS and routing**

- Listen for `https://` on port 443.
- Use a certificate that validates against the public CA trust store.
- Don't redirect anywhere on this route. The URL we configure has to be the final destination.
- We picked the path `/claude/verdicts`. Anthropic appends no suffix and posts to the configured URL as a whole, so any path would work.

**Headers to pass through unchanged**

| Group | When present | Contents |
| --- | --- | --- |
| Fixed | Every request | `Content-Type: application/json`, `User-Agent: anthropic-dlp/1`, `Accept-Encoding: identity` |
| Custom | If our administrator configured any | Whatever was configured |
| Signature | Once the organization has a signing secret | `webhook-*` |

Our server will verify signatures from the `webhook-*` group, so please make sure no filter strips those headers.